A missed SDK milestone in the Model Context Protocol (MCP) release cycle, whether for the beta or the stable version, is escalated by release managers to the Core Maintainers and the SDK Working Group. Release managers also report it in the release guidance. The SDK's delay does not postpone the MCP specification release, and it does not automatically change the SDK's tier.